# The draft-response skill: an overview

Anthropic's GitHub repository anthropics/knowledge-work-plugins contains a plugin called customer-support, and one of that plugin's skills is draft-response. Its job is to draft a professional, customer-facing response that is tailored to three things: the situation, the customer relationship and the communication context.

The skill's description names the occasions it is meant for. These are answering a product question, responding to an escalation or outage, delivering bad news such as a delay or a won't-fix, declining a feature request, and replying to a billing issue.

A support agent calls it as a slash command followed by free text. The argument hint is `<situation description>`, and the usage line reads:

```
/draft-response <context about the customer question, issue, or request>
```

One of the skill's own examples shows how short that context can be:

```
/draft-response Responding to a feature request we won't be building
```

From that input, the skill directs Claude through a workflow of five steps in a fixed order:

1. Understand the context.
2. Research context.
3. Generate the draft.
4. Run quality checks.
5. Offer iterations.

The first two steps collect what Claude needs to know, the third produces the text, the fourth takes place before the draft is presented, and the fifth follows the presentation.

Alongside the workflow, the skill lists seven core principles of customer communication. In its order they are: lead with empathy, be direct, be honest, be specific, own it, close the loop, and match their energy, meaning the customer's. Being direct is glossed as "bottom-line-up-front", because customers are busy.